A reviewer at a telecom company goes looking for the Transcript of a request that an internal network-support bot sent on Monday and can't find it. An admin mentions turning on the compliance toggle only on Tuesday.

The timing may explain the gap. In a workspace with Enterprise Frontier Safeguards (EFS, in beta) on Claude Models on Google Cloud (Anthropic managed), requests sent while the Compliance API is off might not have a Transcript. Turning it on later doesn't guarantee one for those earlier requests.

Confirm that the Compliance API is on before the first request goes out, and keep it on. The **Compliance API** toggle is on the Claude Console's Compliance page, `https://platform.claude.com/data-controls/compliance`. During EFS setup, open that page in another tab so you stay on the Data retention page with your unsaved selections.